**How to set up and publish a design system in standalone Claude Design**

These steps take place in standalone Claude Design at claude.ai/design, which has its own setting, separate from the Design systems setting under Organization settings > Artifacts. The result is a design system: a reusable set of colors, typography, components, and layout patterns that Claude extracts from your assets.

1. **Choose the organization.** Click the current organization name in the lower left corner of the project picker. Select your organization or create a new one, then complete the onboarding flow you are redirected to.

2. **Upload brand and product assets.** Do this during onboarding, or later from organization settings. Four kinds of material work:
   - Codebases: link or upload a repository, such as a React component library, and Claude reads the components and styles.
   - Prototypes: screenshots, web flows, and existing design files.
   - Slide decks or documents: even a well-designed PowerPoint or PDF that reflects the brand can work.
   - Individual assets: logos, color palette files, and typography specimens.

3. **Test the generated design system.** Create a test project and compare the output with your brand. Suitable prompts include "Create a landing page for [your product]," "Design a dashboard showing [relevant metrics]," and "Make a one-pager about [a topic your team commonly presents on]."

4. **Publish it.** When you are happy with the results, turn on the "Published" toggle, which makes the design system available to your team. From then on, projects created from the Claude Design home screen in your organization use it instead of the default.